Rafael, a running coach, logged his Apple Watch out of Claude from his laptop on Monday. By Tuesday the watch was signed in again, although he had entered nothing on it, and he suspects the logout failed.

What he saw is expected behavior for Claude on Apple Watch. Terminating a session from Claude's Active sessions list, found under Settings > Account, normally means the device must log in again to reach the account. An Apple Watch handles that step on its own: it signs in again by itself when it is near the owner's iPhone. Choosing "Log out" from the three-dot menu (⋮) beside the watch's entry therefore won't keep it signed out while the iPhone is close by. Signing out of Claude for Apple Watch has its own instructions in the Claude Help Center.